Code with Claude is an Anthropic event designed for software developers, engineers and technical leaders who are building with AI. According to Anthropic, its sessions are tailored to different levels of experience, so that someone just getting started with Claude and an experienced builder can each find sessions suited to their level.